**Scheduled runs and bypass permissions mode in the Code tab**

A scheduled task's run in the Code tab of Claude Desktop 20.12914.0 or later treats approvals for local Microsoft 365 connector write tools narrowly: an approval covers only that run, and an **Always allow** from another session doesn't count. Bypass permissions mode works the other way. In a Code session in that mode, Claude calls write tools with no prompt, except for eleven: the eight send tools, `outlook_delete_event`, `outlook_respond_to_event` and `outlook_set_vacation`. A tool set to `"ask"` in `toolPolicy` still prompts in every mode.